**Q: Wasn't the "teleport" feature in Claude Code 2.0.24 for pushing my terminal work up to the web version?**

It ran in the other direction. What 2.0.24 added for Claude Code Web was support for Web -> CLI teleport, which starts on the web and ends in the command-line tool. Sending background tasks to Claude Code on the web is listed separately in Anthropic's changelog, under 2.0.45, and is done by starting a message with `&`.

Claude Code 2.0.24 also carried a change for Bedrock users: it began displaying the output of `awsAuthRefresh` when auth is required.